# Questions from a network reviewer about Claude for Government

These answers describe the Claude Desktop application on Claude for Government.

**Where does the application send inference requests?**
It sends them to the Claude for Government service hostname that your agency was given at onboarding. Configuration comes from the same host.

**What does sign-in touch?**
The user's default browser handles sign-in. It needs a path to the service hostname, to your agency's identity provider, and to the Claude for Government sign-in service, a separate host that your Anthropic representative provides.

**Can we use the IP addresses in the Claude API documentation for firewall rules?**
Those addresses are for the Claude API, not for the Claude for Government hosts. Claude for Government publishes no IP addresses for its service and sign-in hosts.

**Could someone use a personal Claude account here, or an agency account on claude.ai?**
Neither works. Personal accounts can't sign in to Claude for Government, and Claude for Government accounts can't sign in to `claude.ai`, which leaves no shared sign-in surface to restrict.

**Does all traffic go through our proxy?**
Not all of it. The application follows the operating system's proxy settings and honors PAC URLs, but some traffic bypasses the proxy. Commands in the Cowork sandbox virtual machine connect directly where no proxy settings reach the sandbox, which is the case on Linux.

**Is TLS inspection compatible?**
It should work. Validate it in your environment before rollout.

**Does a web search go from the device to the search provider?**
No. It passes through your proxy to the Claude for Government service, whose onward call to the provider starts from inside the FedRAMP High boundary.